Ticking "keep me logged in" on a crossword site changes what logout later does. For solvers who tick it, the site requests the `offline_access` scope during Claude login. For the others it leaves that scope out. The developer wants one logout routine that covers both groups.

Signing in with Claude, currently a beta whose behavior can change, treats revocation of the two differently.

A sign-in with `offline_access` makes a sign-in connection between the person and the app. Send the newest refresh token, or the access token that came with it, as `token` in the revocation request. That ends the connection and all of its access and refresh tokens.

A sign-in without `offline_access` makes no connection and returns no refresh token. Sending its access token ends only that token, and `revoked_connection_ids` in the response is empty. The routine should accept that empty result as normal for these solvers.